Members have to connect again after a Claude Enterprise MCP tunnel marked "This is a beta tunnel" is replaced, because the replacement's new domain changes every connector URL. The old connectors stay in place while an Owner adds the new ones and members move across. Removal waits until members are connected, and the Owner then deletes the custom connectors for the old domain in **Organization settings > Connectors**.